**Grants to Anthropic aren't enough if other controls stand in the way**

The setup file for Enterprise Frontier Safeguards (EFS, beta) customer-owned storage grants Anthropic's accounts access to your Google Cloud bucket, but other controls in your organization also have to let them through. Make sure that no IAM deny policy covers those accounts and that IP filtering leaves them alone. If a perimeter exists, Anthropic's accounts need admission to `storage.googleapis.com` whatever source they come from, which you provide with an ingress rule in VPC Service Controls.